A computer vision engineer named Tunde needs to know how wide and tall each image of a shared screen is before his model can look at it. In the Zoom Video SDK for Windows, raw screen-share frames arrive in the `onRawDataFrameReceived` callback as `YUVRawDataI420*` objects, and each object reports its own size through `GetStreamWidth()` and `GetStreamHeight()`.

The Zoom plugin's screen-share example, part of the `anthropics/knowledge-work-plugins` repository, checks the pointer before touching it and returns early when it is null:

```cpp
void onRawDataFrameReceived(YUVRawDataI420* data) override {
    if (!data) return;

    int width = data->GetStreamWidth();
    int height = data->GetStreamHeight();
}
```

This method belongs to a class derived from `IZoomVideoSDKRawDataPipeDelegate`, the interface that receives frames from a share's raw data pipe. Tunde reads both integers from every frame that passes the null check.